**Q: Is the first reply from the Zoom plugin's `start` skill supposed to stay at the architecture level, with the detail coming later?**

Yes, provided it also gives you something to act on. The third operating rule of the `start` skill, part of the partner-built Zoom plugin for Claude in anthropics/knowledge-work-plugins, says: "Keep the first response architectural and actionable, then go deep." Depth follows that opening answer. The fourth rule governs extra material: Claude is to pull in deeper references, such as the plugin's `webhooks` or `oauth` references, only when they directly help the current decision or implementation. A reference with no direct bearing on the step at hand is left out.